# Five mistaken assumptions about calling Claude on Bedrock's `bedrock-runtime` endpoint

Each item concerns a regional endpoint (CRIS) on Amazon Bedrock, selected with a model ID prefix such as `us.` and a covered region such as `us-west-2`.

**"A cURL request names the model in its body."** The model ID sits in the URL: `https://bedrock-runtime.us-west-2.amazonaws.com/model/us.anthropic.claude-opus-5-6/invoke`. The JSON body contains `"anthropic_version": "bedrock-2023-05-31"`, `max_tokens` and `messages`. Signing uses `--aws-sigv4 "aws:amz:us-west-2:bedrock"`, `-u "$AWS_ACCESS_KEY_ID:$AWS_SECRET_ACCESS_KEY"` and `-H "x-amz-security-token: $AWS_SESSION_TOKEN"`.

**"The Rust client needs no version setting."** Models numbered 4.6 or lower, whether addressed as `us.anthropic.claude-opus-4-6-v1` or `global.anthropic.claude-opus-4-6-v1`, require a default header on the `anthropic::platforms::bedrock` builder:

```rust
let client = bedrock::ClientBuilder::from_env()
    .region("us-west-2")
    .default_header("anthropic-version", "bedrock-2023-05-31")
    .build()?;
```

Requests then go through `client.messages().create(params).await?`.

**"Ruby always needs a region argument."** A bare `Anthropic::BedrockClient.new` resolves it from `AWS_REGION`, while `Anthropic::BedrockClient.new(aws_region: "us-west-2")` sets it explicitly. In `client.messages.create`, `model: "us.anthropic.claude-opus-4-6-v1"` is the US regional choice and `model: "global.anthropic.claude-opus-4-6-v1"` is global cross-region inference.

**"Setting a `us.` model in C# also sets the region."** The default credentials of `AnthropicBedrockClient` (namespace `Anthropic.Bedrock`) read it from `AWS_REGION`. The client is built from `await AnthropicBedrockCredentialsHelper.FromEnv()`, followed by `?? throw` for missing credentials. `Model = "us.anthropic.claude-opus-4-6-v1"` belongs in the `MessageCreateParams` passed to `client.Messages.Create`.

**"Java needs AWS keys written in code."** `AnthropicOkHttpClient.builder().backend(BedrockBackend.fromEnv()).build()` uses the default AWS credential provider chain, with `BedrockBackend` imported from `com.anthropic.bedrock.backends`. The regional model is set by `.model("us.anthropic.claude-opus-4-6-v1")` on `MessageCreateParams.builder()`.

For SDK calls to Claude Opus 4.6 and other models numbered 4.6 or lower, the latest SDK's default API version, `2026-10-21`, is unsupported on Bedrock and can produce a 400 error. Keep the SDK pinned to a version from before that default.